**Enabling a federation rule in a second workspace**

Creating a Claude API federation rule (beta) takes one `workspace_id`, yet the rule can serve more workspaces afterward. To see where a rule is enabled, read `workspace_ids` in preference to `workspace_id`, which on the returned object is the legacy binding to a single workspace. An empty `workspace_ids` array can occur on an older rule that has only the legacy binding. Further workspaces are added, and workspace enablement is managed, through the sub-resource `/federation_rules/{federation_rule_id}/workspaces`.